A support-tools developer named Tomasz has a freshly wiped laptop and an hour to start contributing to a plugin project. He expects to spend much of that hour installing packages and asks a colleague which toolchain he needs.

For the anthropics/claude-tag-plugins repository, which holds plugins that connect @claude to SaaS services, the answer is short. The only runtime dependencies are `curl` and `jq`, and they are there for the bundled scripts. No package manager setup is needed, so there is no dependency installation step after cloning. Setup consists of two commands:

```sh
git clone https://github.com/anthropics/claude-tag-plugins.git
cd claude-tag-plugins
```

Once Tomasz has `curl` and `jq` on the machine and has run these two commands, he is ready to work on the repository.